**Held-out tasks and repeated runs behind the configuration search results**

Fifty-seven tasks that the search never read supplied the held-out numbers, while the other 57 of 114 served as search tasks. Anthropic used this split for its tau2-bench retail experiments with `hillclimb`, the Claude API skill's automated configuration search. The number of runs depended on what was being scored: two runs decided whether a step stayed, and three held-out runs were averaged for the starting configurations and for the final confirmed one.